**Finding out who sent an organization invite**

Five kinds of sender can be behind an invitation in the Claude API. A user is reported as `user_actor` (`user_id`), a service account as `service_account_actor` (`service_account_id`), an Admin API key as `admin_api_key_actor` (`admin_api_key_id`) and an API key as `api_actor` (`api_key_id`). Anthropic staff appear as `anthropic_actor` and go unnamed, so the `email_address` there never holds anything but null. When no sender was recorded, the whole value is null. This information sits in `created_by` on the `OrganizationInvite` object returned by `POST /v1/organizations/invites`.